**Wasn't Humach's stated reason for bringing in Claude to get rid of its human support agents?**

That isn't the aim described in the Claude customer case study on Humach. The customer experience provider wanted its human agents to be able to take on more complex customer interactions, and it expected this to bring higher job satisfaction, longer agent tenure and a better customer experience. Self-service was part of the plan too: the case study says that in a time of global service shortages, effective customer self-service was key to preventing undesirable call experiences and customer dissatisfaction.